**One customer over time: how a linked-billing record changes**

This timeline follows a fictional customer, Harbor Maps, through linked billing in Claude Platform OAuth. The product is a Beta Service, offered under the developer's agreement with Anthropic and the Service Specific Terms. Its endpoints, parameters and behavior can change during the beta, and it might not suit production use.

**March: a profile exists.** The app owner creates a user profile for Harbor Maps, with an ID starting `uprof_`. The profile lives in the app owner's organization and is made so that the customer can be linked. No link has happened yet, so `GET /v1/user_profiles/{id}` returns `not_connected` in `connection_status.type`, and the Claude Console reads **Not linked**.

**April: a connection exists.** Harbor Maps links. The result is a connection, with an ID starting `ocon_`, that ties their Claude organization to the profile. The status is now `connected`.

**July: the customer leaves.** A Harbor Maps employee with the Billing role unlinks the app, which members with the Admin role there can also do. The recorded reason is `revoked_by_admin`. Had the app owner's organization or back end cut the link, the reason would read `revoked_by_app_owner`.

**August: the history shows.** The profile doesn't fall back to its March value. It reports `disconnected`, shown as **Unlinked**, because it was linked once and its connections have ended. Only a profile that was never linked to the app reports `not_connected`.

At every point on this timeline, the response also carries `oauth_connections.data`, the list of the profile's connections to the app. It comes back whichever of the three statuses applies, holds 100 connections at most, and has `truncated` set when entries might be missing.